A developer learning to build multi-agent apps clones Anthropic's cwc-workshops GitHub repository and finds a note about a company that was turned down as an investment. She wonders whether it is real deal data and what the app does with it.

The note is `production-ready-agent/seed/memories/keswick.md`, titled "Keswick Drives - PASSED (2025)". It belongs to Deal Desk, a Claude Managed Agents workshop app that puts a chat interface over a multi-agent M&A (mergers and acquisitions) research team. Keswick Drives and its financials are made up: the workshop's README says "All companies and financials are fictitious."

The file is a seed memory entry, one of the shared workshop assets under `seed/`. Deal Desk's coordinator agent, which delegates to four research sub-agents in parallel, reads prior-deal lessons such as this one from a memory store. The workshop is sample code, not maintained and not accepting contributions.